**MCP Bundle icon requirements**

The icon of an MCP Bundle (`.mcpb`), the format that packages a local MCP server for Claude Desktop, has a set format and size. It must be a PNG with transparency. The minimum size is 256×256px, and the recommended size is 512×512px. These requirements apply when a developer chooses to include an icon, since the icon itself is optional.